`token_endpoint_auth_method: "none"` is the method Claude's CIMD (Client ID Metadata Document) client uses when it authenticates to a connector's authorization server as a public client. No client secret is sent, so the token endpoint must accept PKCE-only requests (RFC 7636). The server signals this in its metadata:

```ts
token_endpoint_auth_methods_supported: ["none"],
```

A confidential alternative exists: when the authorization server metadata lists `private_key_jwt`, Claude can present a second, confidential metadata document instead.